**`gcpAuthRefresh`: input limits and timeout**

The `gcpAuthRefresh` setting gives Claude Code a command for renewing GCP credentials on Google Cloud's Agent Platform (formerly Vertex AI). Claude Code shows you what the command prints but can't send it interactive input. That design works well for browser-based authentication, where the CLI displays a URL and you complete the sign-in in the browser. If authentication doesn't complete, the refresh command times out after three minutes.